**Q: My Claude Code PreToolUse hook exits 0, which I thought meant "approved". Why am I still getting permission prompts?**

Exit 0 is not an approval. From a Claude Code hook it means only that the hook has no objection. When a `PreToolUse` hook, the kind that runs before a tool call executes, exits 0 without returning a decision, the tool call continues into the normal permission flow, and that flow can still prompt you.

To skip the interactive prompt, have the hook exit 0 and also print a JSON object to stdout with `hookSpecificOutput.permissionDecision` set to `"allow"`. Even then, deny and ask rules and certain other prompts still apply.